**Q: My Claude Code self-hosted runner logged `SSE stream ended by server`, then `SSE reconnected after`. So it broke and then recovered, and the message got through, right?**

Neither conclusion follows. A single `SSE stream ended by server` line is normal. It matters when it appears again and again, and then you should check your proxy's time limit for long-lived responses, since the event stream that delivers a session's messages can stay open for up to an hour.

`SSE reconnected after` doesn't mean that anything reached the session. Look after it for one of the other SSE lines, such as `SSE connect failed (` or `SSE liveness timeout`, and act on that one.

These lines apply to runners on v2.1.287 or later at the default `--log-level info`, in self-hosted environments (public beta, Team and Enterprise plans).